**A conversation about a file the agent could not find**

Two engineers were looking at a Claude Managed Agents (beta) session whose agent had been asked to fix typos in a product catalog.

"I attached it like this," said Ines, showing the resource entry:

```ts
{ type: "file", file_id: file.id, mount_path: "/catalog/items.json" }
```

"My prompt says to open `/catalog/items.json`, and nothing is there. Was I supposed to create the `catalog` folder first?"

"No, parent directories get created for you," Tomasz said. "The absolute path is also the right form for that field. The trouble is the root. A file's `mount_path` is resolved under `/mnt/session/uploads/`, so your catalog is at `/mnt/session/uploads/catalog/items.json`. Put that whole path in the prompt."

Ines asked whether dropping `mount_path` would be simpler.

"It's allowed, since the field is optional. The file would then land at `/mnt/session/uploads/<file_id>`, and your prompt would have to carry that ID in the path."

"What about a bare name such as `items.json`? The agent starts somewhere."

"It starts in `/workspace` by default, and the uploads directory isn't inside it."

She corrected the path and then pointed to the prompt's last line, which told the agent to save its changes over the original.

"That line has to change too," Tomasz said. "File resources are mounted read-only. The agent writes a modified version to a new path. This is a cloud environment and you want to download the result, so ask for `/mnt/session/outputs/items.json`."